**Q: I attached several long PDFs to one Claude API request and got a 400 about a document text limit. Is that only about PDFs? Another request with web search hit it too.**

It has two triggers. The Messages API (`POST /v1/messages`) returns HTTP 400 with `document_text_limit_exceeded` in `error.details.error_code` when either of these holds:

- The PDFs in the request hold too much text.
- The request's cited documents and web search results could be split into too many sentences.

Your PDF request may match the first condition, while the one with web search results may match the second. The remedy is the same whichever applies: send less text in the request.